**Q: `ApiKey` or `APIKey` for a new exported name in the Anthropic Go SDK?**

Use `APIKey`. The `REVIEW.md` in anthropics/anthropic-sdk-go reports as Important a new hand-written public name, parameter or option that has a word in the wrong case. In PascalCase and camelCase, an initialism must be in capitals, as in `APIKey` and `UserID`, unless it starts a camelCase name. A product name that isn't an initialism must keep its capitals, as in `GitLab`. Two situations are exempt from the casing rule: the name overrides or implements an existing one, or it is the same option on another client.